`engagementId` is the key that state should be stored under in a Zoom Contact Center web integration. The Contact Center web troubleshooting guide in the Zoom plugin, a partner-built plugin in Anthropic's knowledge-work-plugins repository, says that engagement data gets overwritten when state is keyed globally instead of by `engagementId`. Its fix is to persist state and restore it per engagement key.